Some broken classifier definitions get repaired in the very pull request that shows the problem, using the refusal messages listed under **Policy files in this change**. Claude Approvals, the GitHub check that reports who has yet to approve a pull request, signals this case with one of two check titles. One is **This change breaks a policy file**, where a policy file names that classifier. The other is **A classifier definition is not valid**.